**Isn't AI finding serious security holes still a few years off? That's how I'd been planning.**

Anthropic disagrees with that timeline. Its article "Zero Trust for AI agents," dated May 27, 2026, says of AI-accelerated offense: "This is not a future concern." The reason it gives is that models can already find serious vulnerabilities that traditional tooling and human reviewers have missed for years. The same article states that frontier AI models are shrinking the gap between a vulnerability and a working exploit from months to hours, which Anthropic describes as something already under way.